The `memo` skill in Anthropic's legal-clinic plugin (anthropics/claude-for-legal) treats the Rule part of an IRAC memo (Issue, Rule, Application, Conclusion) as "a research gap, not a conclusion." A `[RESEARCH NEEDED: ...]` block says what the student must find, where to begin, and that `/research-start` offers a roadmap. The skill's habitability example shows the form:

```
[RESEARCH NEEDED: [State] habitability doctrine — warranty of habitability
elements, what conditions qualify, remedies available including rent offset.
Start with: [State] landlord-tenant statute, then case law on heater/heat
specifically. See /research-start for a roadmap.]
```